Priya runs a one-person bookkeeping practice and pays for Claude's Max plan. She has used Claude Duet for months and has several scheduled tasks set up. Before reorganizing her work, she has started copying each task's description into a spreadsheet by hand so that she has a record.

She can stop copying. On the Pro, Max, and Ultra plans, a Claude data export includes Claude Duet chats, working notes, and scheduled tasks. Priya requests one by clicking "Export data" under Settings > Privacy on the Claude web app or Claude Desktop.

One thing stays out: the export doesn't include her files. If she wants those in her archive too, the data export won't supply them, and she has to keep them some other way.